**Why a hook never runs under `setting_sources=["project"]`**

A Python agent built with the Claude Agent SDK can load its slash commands and CLAUDE.md correctly while its hooks, the scripts meant to fire before or after tool calls, stay silent. This happens when the hooks are configured in `.claude/settings.local.json` and the explicit list of setting sources omits the one that reads that file. The missing entry is `"local"`:

```python
setting_sources=["project", "local"]
```

That is the value used for hooks in the Claude Cookbook's chief of staff agent (published September 12, 2025). Omitting the option entirely loads all sources from claude-agent-sdk 0.2 onward, personal `~/.claude` settings among them, while `setting_sources=[]` runs the agent in isolation.